The UK entry in the hiring-review skill of Anthropic's employment-legal plugin (anthropics/claude-for-legal) says there is no at-will employment (termination without cause or notice) in the UK. According to the skill, employees have statutory protections from day 1: unfair dismissal protection applies after 2 years of service, and automatic unfair dismissal for protected reasons applies from day 1. It also says the offer letter must contain the written statement of particulars (ERA 1996 s.1), covering pay, hours, notice period, holidays, pension, and disciplinary/grievance procedures.